**Q: I have a tool-calling loop in Python on the Claude API. Where exactly should the prompt caching markers go? Code, please.**

One working pattern uses three of the four explicit cache breakpoints, the markers that end a cacheable prefix. They go on the system prompt, the first user turn and the newest user turn:

```python
system = [{"type": "text", "text": prompt, "cache_control": {"type": "ephemeral"}}]

# before each request
messages = list(history)
for k in {0, len(messages) - 1}:
    *before, last = messages[k]["content"]
    messages[k] = {"role": "user", "content": [*before, {**last, "cache_control": {"type": "ephemeral"}}]}
```

Here `prompt` is your system prompt text and `history` is the conversation, whose user turns hold lists of content blocks. The loop copies the history and adds `cache_control` to the last content block of the first and newest messages. Each request then sends `system` and `messages` instead of `prompt` and `history`.